**Q: Once the sentry-autofix agent is connected to Sentry, which operations can it call? I'd like the exact list.**

The agent in the sentry-autofix quickstart, a Claude Managed Agents project in anthropics/claude-quickstarts, allowlists five tools from the Sentry MCP server:

- `get_sentry_resource`
- `find_organizations`
- `search_issues`
- `search_events`
- `analyze_issue_with_seer`

This allowlist is separate from the OAuth scopes on the credential. The `sentry-login` helper requests the scopes `org:read`, `project:write`, and `event:write` for the token stored in the Anthropic vault, while the tool allowlist is set on the agent. The last tool in the list involves Seer, Sentry's paid add-on for root cause analysis.